Marcus works days as a paralegal and takes law classes in the evening. He often lands on the correct result in a case but cannot say how the court got there, and he worries about follow-up questions in class.

The `cold-call-prep` skill, part of the Law Student plugin in Anthropic's claude-for-legal repository, treats that kind of answer as unfinished. During its drill, in which Claude asks predicted class questions one at a time, the skill tells Claude not to let a right-but-sloppy answer slide. Claude is to ask the student to explain instead. The skill's sample line is: "You got there, but explain — why does the court's reasoning support that?" Claude moves on with a simple acknowledgment only when an answer is both right and well-reasoned.